The `useEffect` with dependencies `[client, chatClient]` in the Zoom plugin's React `Chat` example (anthropics/knowledge-work-plugins, Zoom Video SDK for Web) handles loading and subscribing. It first fills state from the chat client, then registers four event handlers, and its cleanup function unregisters those same four with `client.off`.

```typescript
useEffect(() => {
  setMessages(chatClient.getHistory());
  setReceivers(chatClient.getReceivers());
  setPrivilege(chatClient.getPrivilege());
  // handlers defined here

  client.on('chat-on-message', handleMessage);
  client.on('chat-privilege-change', handlePrivilege);
  client.on('user-added', handleUserChange);
  client.on('user-removed', handleUserChange);

  return () => {
    client.off('chat-on-message', handleMessage);
    client.off('chat-privilege-change', handlePrivilege);
    client.off('user-added', handleUserChange);
    client.off('user-removed', handleUserChange);
  };
}, [client, chatClient]);
```